Zero data retention for Claude Code, customer-managed encryption keys and a HIPAA-ready Enterprise plan do not stop Anthropic from keeping what someone records about a security control in claude.ai Organization settings. Under each of these arrangements the statement is still stored. For each control, Anthropic holds the most recent statement and the comment saved alongside it, if there is one. That statement is the control's latest attestation on the Security posture page, which is headed Security Center.